**Decision guide: vault call or resource call for a token in Claude Managed Agents (PHP)**

Before storing or replacing a token in Claude Managed Agents (beta, `$client->beta` in the Anthropic PHP SDK), ask what the token is for.

| The token is for | It is kept in | It reaches the session through | It is replaced with |
|---|---|---|---|
| An MCP server, such as GitHub's or Slack's | A vault, the store for MCP credentials | `vaultIDs` | `vaults->credentials->update` for an `mcp_oauth` credential |
| A mounted GitHub repository | The `github_repository` session resource, as `authorization_token` | `resources` | `sessions->resources->update` |

A GitHub integration can involve both rows, and one session call joins them. The agent, environment and vault already exist here:

```php
$session = $client->beta->sessions->create(
    agent: $agent->id,
    environmentID: $environment->id,
    asyncTools: ['type' => 'enabled'],
    vaultIDs: [$vault->id],
    resources: [[
        'type' => 'github_repository',
        'url' => 'https://github.com/org/repo',
        'mount_path' => '/workspace/repo',
        'authorization_token' => 'ghp_your_github_token',
    ]],
);
```

**If an MCP OAuth token changed,** pass `$credential->id` positionally to `$client->beta->vaults->credentials->update`, add `vaultID: $vault->id`, and send an `auth` array with `'type' => 'mcp_oauth'`, the new `access_token`, the new `expires_at` and `'refresh' => ['refresh_token' => '...']`. The server URL, token endpoint and client settings stay out of that call.

**If the repository token changed,** look up the resource's ID with `$client->beta->sessions->resources->list($session->id)` and call `$client->beta->sessions->resources->update($repoResourceId, sessionID: $session->id, authorizationToken: 'ghp_your_new_github_token')`. Here the token is a named argument, `authorizationToken`, unlike the snake_case array key `authorization_token` in the session call above.